**CLAUDE.md in a Claude Cowork folder**

`CLAUDE.md` is the file that gives Claude Cowork instructions for one folder. Add it to a folder you've selected in a session and describe in it how you want Claude to work there. You can create and edit the file yourself, or ask Claude to do so. When Claude reads or changes it, the session lists the file as **Folder instructions**. Working in a folder on your computer requires Claude Desktop.